Yasser Elsaid is the founder of Chatbase, an AI customer support platform that uses Claude. Anthropic's case study says he started the company after seeing the potential of emerging AI technologies, such as vector databases, to revolutionize customer support. He had studied demos in which AI engaged in meaningful conversations with data and recognized what that could mean for customer service.